**Design note: what a Claude cost search publishes**

An eval-driven search for a cheaper Claude configuration (a model tier plus an effort level) produces two kinds of runs. Selection runs pick a winner. Confirm runs, with criteria registered ahead of time, repeat the winner fresh. Three rules govern the final numbers.

*The confirm supplies the headline.* A selection round can look better than the configuration really is. In one measured migration on a frontier-hard eval, the winner did not satisfy the stability clause of its confirm. The defensible verdict had three parts: the cost cut was firm, mean quality was comparable within noise, and the winner was noisier than baseline.

*Savings are fresh-run means.* Picking the most flattering point in a spread inflates the claim. In that same program, one selection pass, the cheapest, showed -50% relative to the same model's high effort setting and -48% relative to the old-model baseline. Averaged over fresh runs, those comparisons were -46% and -43%, and those are the figures to publish.

*Both arms use one stated cost basis.* An eval harness keeps its own token ledger, which may count cache reads and writes differently from Claude API billing. The percentages above came from such a ledger. When both arms were re-priced as the API bills cached tokens, with exact counts taken from the cache breakpoints, the baseline saving fell from -43% to roughly -40%. Either basis gives a fair comparison as long as the winner and the baseline are priced the same way, and ratios on a shared basis hold up better than absolute costs.